**Q: I always figured typing `owner/repo` meant HTTPS. Claude Code cloned our private marketplace over SSH, though. How does it choose, and can I force HTTPS?**

The GitHub shorthand isn't tied to HTTPS. When you add a private plugin marketplace as `owner/repo`, Claude Code first tests whether your SSH key authenticates to `github.com`. A working key leads to an SSH clone, and otherwise the clone goes over HTTPS.

To skip the test and use HTTPS every time, set `CLAUDE_CODE_PLUGIN_PREFER_HTTPS=1`. Keep in mind that Claude Code never prompts for credentials, so an HTTPS clone of a private repository needs access already available through a git credential helper, such as what `gh auth login` sets up.